`clientId` and `clientSecret` in the Zoom RTMS handshake signature hold different credentials depending on the app type. For a General App, `clientId` is the OAuth Client ID and `clientSecret` is the OAuth Client Secret. For a Video SDK App, `clientId` is the SDK Key and `clientSecret` is the SDK Secret. The Zoom plugin's RTMS guide in anthropics/knowledge-work-plugins puts `clientId` first in the signed message and uses `clientSecret` as the HMAC-SHA256 key.

```javascript
const message = `${clientId},${idValue},${streamId}`;
crypto.createHmac('sha256', clientSecret).update(message).digest('hex');
```